Converting an existing Go agent from complete responses to streamed events leaves the setup arguments untouched. The tool slice (`[]anthropic.BetaTool`) and the `anthropic.BetaToolRunnerParams` struct, with `Model`, `MaxTokens` and `Messages` nested in `BetaMessageNewParams`, carry over as written. In the constructor call to Claude's beta tool runner, `NewToolRunner` is replaced by `NewToolRunnerStreaming`, and you then iterate `runner.AllStreaming(ctx)`. The tool `searchDocuments` is assumed to be defined already.

```go
runner := client.Beta.Messages.NewToolRunnerStreaming( // was NewToolRunner
	[]anthropic.BetaTool{searchDocuments},
	anthropic.BetaToolRunnerParams{
		BetaMessageNewParams: anthropic.BetaMessageNewParams{
			Model:     anthropic.ModelClaudeOpus5_6,
			MaxTokens: 1024,
			Messages: []anthropic.BetaMessageParam{
				anthropic.NewBetaUserMessage(anthropic.NewBetaTextBlock(
					"Search for information about the climate of San Francisco",
				)),
			},
		},
	},
)
```